# Recording Consent in the Zoom Video SDK for Windows

When a cloud recording starts in a Zoom Video SDK session, participants may need to consent to it. The Windows example in the partner-built Zoom plugin (anthropics/knowledge-work-plugins) handles consent through two callbacks on `IZoomVideoSDKDelegate`, the interface through which an application receives session events.

The first is `onCloudRecordingStatus(RecordingStatus status, IZoomVideoSDKRecordingConsentHandler* handler)`, which delivers cloud recording status changes. Its second argument is the consent handler, and it offers two responses, listed here as alternatives:

```cpp
void onCloudRecordingStatus(RecordingStatus status,
                            IZoomVideoSDKRecordingConsentHandler* handler) override {
    if (handler) {
        // Options:
        handler->accept();   // Accept recording
        handler->decline();  // Decline (will leave session)
    }
}
```

Calling `accept()` agrees to the recording. Calling `decline()` refuses it, and the user leaves the session as a result.

The `if (handler)` test is there because the pointer can be NULL. Not every session requires consent, and a NULL handler simply means that this one does not. The plugin's guide describes that case as normal.

In its full delegate, the example passes the status and the handler together to `RecordingManager::OnRecordingStatus`, a method of its own wrapper class:

```cpp
m_recordingManager->OnRecordingStatus(status, handler);
```

That method accepts consent automatically when a handler is present, and a comment there notes, "In production, you may want to prompt the user".

The second callback, `onUserRecordingConsent(IZoomVideoSDKUser* user)`, identifies a user who gave recording consent. The example writes the name to the console with `std::wcout`:

```cpp
void onUserRecordingConsent(IZoomVideoSDKUser* user) override {
    std::wcout << L"User gave recording consent: " 
               << user->getUserName() << std::endl;
}
```